**Q: Lifecycle hooks run outside the session, so a broad org-wide git token in my hook is safe from it, right? Claude Code self-hosted runner.**

That assumption is wrong. Treat any credential your hook hands to git as one the session can obtain. Git running in a lifecycle hook such as `post-session` reads configuration files that a session can write. A credential helper or filter driver named in one of those files runs with your hook's privileges, and settings there can redirect a push whatever remote you name.

Mint the credential so that it can do no more than the intended push, for example the push of a rescue branch holding uncommitted work. This applies to Claude Code self-hosted environments, in public beta on Team and Enterprise plans.